Halfway through Anthropic's Eval-Driven Agent Development workshop, Mei, a data analyst, has finished installing everything but has no agent to run yet. The script that generates slides needs to know which agent and which cloud environment to use, and she has not created either one.

The workshop creates both from YAML definition files, using the `ant` CLI:

```bash
ant beta:environments create < resources/workshop-pptx.environment.yaml
ant beta:agents create        < resources/agent.yaml
```

The first command creates the cloud environment from `resources/workshop-pptx.environment.yaml`. The second creates the Claude Managed Agent, the slide-deck generator, from `resources/agent.yaml`.

Mei then pastes the returned IDs by hand into `src/create-slides.ts`, as `ENVIRONMENT_ID`, `AGENT_ID` and `WORKSPACE_ID`. That file is the script that starts a Claude Managed Agents session and downloads the pptx, so the IDs go in before she runs the agent on a task.